**Pendo's Agent Stack Compared: Earlier Approaches and Claude Managed Agents**

Pendo, a product analytics company, runs its usability-fixing product Novus on Claude Managed Agents, Anthropic's APIs for building and deploying cloud-hosted agents. The contrasts below are those drawn by Zain Lakhani, Pendo's Chief AI Officer.

| Area | Earlier approaches | With Claude Managed Agents |
|---|---|---|
| Time | About three months of homegrown attempts that did not work for Pendo | About three days to production |
| Sessions | Stored on disc, then located, retrieved, uploaded and re-downloaded for every interaction | Session management provided |
| Shared memory | The same kind of manual work | Provided |
| Sandboxing | A gap Pendo filled itself | Provided |
| Defining agents | Other frameworks required lots of code and self-constructed graphs and nodes | Sub-agents defined in plain language |
| Tool routing | With other providers, Pendo built the routing logic | Claude handled it once told what to call when |

The plain-language sub-agent architecture changed who does the design work. Lakhani said Pendo's designers and product managers define the sub-agents and how the intelligence should work, and they do not need to be engineers to do so.

Routing mattered because of scale. Pendo collects billions of data points daily and trillions in total, and it needed the agent to manage its own tool searching and routing across more than 150 tools without Pendo spelling out every decision path.

The request path changed as well. Before Managed Agents, Pendo was responsible for all the infrastructure around the agent. Now each customer workflow starts a Managed Agents session on the cloud. "We don't route through our own infrastructure for the intelligence anymore. We go directly to Claude," Lakhani said. Pendo passes that session the customer's question, intelligence insights and lessons from past sessions, pairs them with Pendo data, and receives the results.